**Q: Am I right that the allowlist in `legal-builder-hub` starts locked down, and you have to deliberately loosen it?**

Yes. In Anthropic's Claude for Legal, the `legal-builder-hub` plugin installs community legal skills behind an allowlist, which is a source gate covering registries, publishers, connectors and licenses. That allowlist is restrictive by default, and permissive mode is an explicit choice. The plugin also handles non-lawyers differently from what you might expect of an installer: a non-lawyer gets routed to their attorney contact and is not offered an "install anyway" button.